The Code of Conduct of anthropics/claude-code-playground explains, under "Enforcement", where instances of abusive, harassing or otherwise unacceptable behavior may be reported: to the community leaders responsible for enforcement, the maintainers listed in the repository's `CODEOWNERS` file, or to GitHub using its content reporting tools. The document states that all complaints will be reviewed and investigated promptly and fairly. It also obligates all community leaders to respect the privacy and security of the reporter of any incident.